Which IAM role does a session run as in Claude Managed Agents on Amazon Bedrock (beta)? If the session names a role, it runs as that role; otherwise it uses the role named on its agent. Subagents working in a coordinator's session take the session's role instead of their own agent's. The agent-level role is mandatory at agent creation and is set in `execution_identity` (`executionIdentity` for Java and PHP, `ExecutionIdentity` for C# and Go).